**Host may be compromised. Research preview MCP tunnel, Claude Enterprise, page says "Use connect tokens for this tunnel". First move?**

Have an Owner revoke the Tunnels API keys. In claude.ai, go to the **Tunnels** page (**Organization settings > Tunnels**), find **Tunnels API**, and use **Manage keys** to revoke every key that is active. Owner here covers both the Owner and Primary Owner roles.

The same opening action applies if the page shows a **Beta token** instead of that banner, and it applies to four kinds of exposure: a Tunnels API key, a cluster, a host, or an Owner's account. What follows depends on which one it was. For your possibly exposed host, continue with the response for a compromised MCP tunnel once the keys are revoked.